`-extfile` is the OpenSSL option that `/create-docker-mcp-tunnel` (mcp-tunnels plugin) uses when signing the tunnel's server certificate. The alternative, `-copy_extensions`, exists only in OpenSSL 3.0+. Choosing `-extfile` keeps the commands working on OpenSSL 1.1.x and adds the `AuthorityKeyIdentifier` that mcp-proxy, Anthropic's tunnel proxy, requires.

```bash
openssl x509 -req -in /tmp/server.csr \
  -CA data/ca.crt -CAkey data/ca.key -CAcreateserial \
  -out data/tls.crt -days 90 -extfile data/tls.ext
```